**The example release gate hook in `.claude/settings.json`**

The release gate in Anthropic's AI-native SDLC playbook (August 21, 2026) is a `PreToolUse` hook, a script that runs before Claude acts. It uses the matcher `Bash` and type `command`, and it calls `production-gate.sh`:

```json
{
    "hooks": {
      "PreToolUse": [
        {
          "matcher": "Bash",
          "hooks": [
            { "type": "command",
              "command": "\"${CLAUDE_PROJECT_DIR}\"/.claude/hooks/production-gate.sh" }
          ]
        }
      ]
    }
}
```

The script has to be made executable with `chmod +x`. The gate inspects Bash commands only, so deploy tools that Claude calls over MCP need a gate of their own.